To see what Claude's server actually answered, a fitness coaching app's backend developer has been repeating calls by hand with a separate HTTP tool. The regular methods of the Anthropic C# SDK return deserialized objects, but the SDK can also show the HTTP layer. Put `WithRawResponse` in front of any HTTP method call, on a client or on a service, to reach the headers, the status code or the raw body. `StatusCode` and `Headers` are properties of the result, and `RawMessage` holds the underlying `HttpResponseMessage`.

```csharp
using Anthropic;
using Anthropic.Models.Messages;

AnthropicClient client = new();

MessageCreateParams parameters = new()
{
    MaxTokens = 1024,
    Messages = [new UserMessageParam { Content = "Plan a beginner's rowing week" }],
    Model = Model.ClaudeOpus5_6,
};

var response = await client.WithRawResponse.Messages.Create(parameters);
var statusCode = response.StatusCode;
var headers = response.Headers;
var raw = response.RawMessage;
```